Putting translations onto a CDN, or taking them back off it, is something Claude can do from inside a conversation once the right connector is added. The CDN, a content delivery network, is the General Translation CDN, and both publishing and unpublishing are supported; publishing tools request confirmation first. The connector that provides this is General Translation's own, for its AI localization platform for software teams.